A houseplant care app pastes operator notes, such as "frost is forecast, mention indoor care," into the customer's own message. The developer wants those notes treated as real instructions and checks whether the cleaner approach works with the app's model.

Mid-conversation system messages fit: a `role: "system"` message appended to `messages` on `/v1/messages` is applied as a system instruction rather than ordinary user text. The feature is available only on select models, among them Claude Opus 5.5, Claude Sonnet 5.5, and Claude Haiku 5.5, and the list varies by platform. On an unsupported model, the choices are migrating to a supported one or using the top-level `system` field.

The feature is eligible for HIPAA readiness and for zero data retention, with restrictions applying to Covered Models. These messages flow through the standard inference path, and nothing is stored server-side after the response.